For work with Tableau workbooks from Claude, three tools are named on the marketplace listing of the connector that Tableau makes. Listing is covered by `list-workbooks`, getting a workbook by `get-workbook`, and deleting one by `delete-workbook`. Together they are the workbook tools of the Tableau plugin in the Claude marketplace.